**Checklist please: what do I fill in on `customer-key-setup.md` before it goes out?**

Three edits. That file is the set of instructions that a platform company sends to a customer who will create their own encryption key for Enterprise Frontier Safeguards (EFS) on Claude Platform, and it contains placeholders such as these:

```markdown
- Organization ID: <ORGANIZATION_UUID>
- User profile ID: <USER_PROFILE_ID>
```

1. Swap every `<ORGANIZATION_UUID>` for the ID of the organization that carries your customers' traffic.
2. Swap every `<USER_PROFILE_ID>` for this customer's user profile ID.
3. Add where the customer should send the key details.

"Every" matters here, because both placeholders show up again in the AWS KMS key policy block further down the file, not only in the list at the top.